# Runbook: EFS bucket selection on Claude Models on Google Cloud (Anthropic managed)

**Scope.** This runbook is for an admin working in the Claude Console with Enterprise Frontier Safeguards (EFS, beta) and a Google Cloud Storage bucket that has passed **Test setup**.

**Step 1: branch on Legacy Zero Data Retention (ZDR).** If the organization has a Legacy ZDR arrangement, speak with the Anthropic account team before selecting the bucket. Sealed Safety Data might initially go to Anthropic-managed storage. Such an organization also works in a new workspace, choosing the **Enterprise Frontier Safeguards** card and the bucket as part of creating it.

**Step 2: confirm the organization.** Make sure you are in the Anthropic organization whose workspaces will use this bucket. Saving or creating a workspace with the bucket selected can't be reversed: the storage destination is no longer deletable, and the bucket is closed to every other Anthropic organization for customer-owned storage.

**Step 3: fill in both storage settings.** Choose the bucket under **Sealed Safety Data storage**. Then choose one under **Safety Case and Transcript storage**, which holds Transcripts and Safety Cases. These aren't sealed, so your team can read them. The same bucket works for both. On this platform the save fails without a bucket in the second setting. Stop and contact the account team before saving if the setting isn't displayed.

**Step 4: save and verify.** Saving turns off Anthropic Human Review, and that can take as long as 2 hours. On the Workspaces page, open the workspace's side panel and look for **My organization** under **Case review by**.

**Step 5: recover if needed.** For any other value, open the workspace on the Data retention page and click **Save** once more, even with nothing changed. If you can't, or the value stays wrong, contact the account team before real traffic starts.